Cost needs attention when a single agent-written script on self-hosted Claude Managed Agents may, by default, launch 1,000 agents and keep going for about a day. Those are the limits of a dynamic workflow run (beta) until you change them. The client-side control is the session budget, which belongs on each session whose agent has workflows. Mind the unit when entering it: the amount is in cents, and a value of "500" is $5.